The Constant Contact app's listing in the Claude marketplace names 14 tools. The first three on the list are these:

```
check_campaign_schedule_readiness
get_campaign_html_preview
public_render_subject_line_score
```

The listing gives each tool by name only. The other eleven have names that refer to addresses, lists, contacts and email campaigns.